`sampling_loop` is a simplified Python SDK agent loop for Claude's computer use toolset. Each pass calls the Messages API, records Claude's reply, and runs the requested actions in order through `process_tool_calls`, an application helper that returns `tool_result` blocks. Empty results end the loop; otherwise all results go back in one user message. Here `client` is `anthropic.Anthropic()` and `TOOLS` declares only `{"type": "computer_toolset_20260801"}`.

```python
def sampling_loop(model: str, messages: list[MessageParam], max_iterations: int = 10):
    for _ in range(max_iterations):
        response = client.messages.create(
            model=model,
            max_tokens=4096,
            messages=messages,
            tools=TOOLS,
        )
        messages.append({"role": "assistant", "content": response.content})
        tool_results = process_tool_calls(response)
        if not tool_results:
            return messages
        messages.append({"role": "user", "content": tool_results})
    return messages
```